**Q: Our parser crashes on some plugin preference events from the Compliance API because `installation_preference` is null. I thought it always held the new setting?**

It holds the new value only when the action is an update. In a `plugin_installation_preference_updated` activity from GET `/v1/compliance/activities`, which records an org admin changing a plugin's installation preference, `installation_preference` is null for delete actions.

Read `action` first, because it describes what was done. For example, `deleted` indicates that an override was cleared:

```json
{
  "action": "deleted",
  "installation_preference": null
}
```

Those two fields together describe a normal delete, not a malformed record. Note that `action` is itself an optional, nullable string, so your parser should tolerate a missing or null value there as well.